**Retrospective: our quoting service, Claude Opus 5 to Claude Opus 5.6**

*What we shipped.* The quoting service calls the Messages API on the Claude API and now runs on `claude-opus-5-6`. We started the code changes with this command:

```text
/claude-api migrate this project to claude-opus-5-6
```

*What went well.* We tested in a development environment and held back production traffic until that was done, which is the required order for a move to Claude Opus 5.6. The service carries heavy traffic, so we then shifted it over gradually, as any high-volume Claude API workload should.

*What review caught.* The model delivers each quote through a tool, but our handler still assumed that every response held some text. An application whose model answers through a tool has to cope with responses that have no text on Claude Opus 5.6, so we rewrote the handler.

*What we nearly skipped.* Nobody owned refusals. Planning for them and setting up a fallback belongs to the migration from every starting model, even Claude Opus 5.5 and Claude Sonnet 5.6. We added both before launch.

*What took longer than planned.* Two more universal steps were revisiting the output token limit and reviewing our prompts. The limit discussion overlapped with thinking: Claude Opus 5.6 doesn't let us disable it, and code coming from Claude Opus 5 has to handle thinking blocks in every response and budget for their tokens.

*Action item.* Give the refusal plan, the output limit and the prompt review named owners at the start of the next migration.